# Worked Example: Passing a Bearer Token to Claude Code on Microsoft Foundry

A platform team has a sign-in script that already obtains a Microsoft Entra ID access token for its Foundry resource, `my-resource`. The team wants its developers to run the Claude Code CLI with that token. This is the case that bearer token authentication is meant for: another process, such as a host application or a sign-in script, has fetched the token, and Claude Code only has to present it.

The team's Bash environment looks like this, where `your-entra-access-token` stands for the token from the script:

```bash
export CLAUDE_CODE_USE_FOUNDRY=1
export ANTHROPIC_FOUNDRY_BASE_URL=https://my-resource.services.ai.azure.com/anthropic
export ANTHROPIC_FOUNDRY_AUTH_TOKEN=your-entra-access-token
```

The first line enables the Microsoft Foundry integration. The second gives the full base URL, and `ANTHROPIC_FOUNDRY_RESOURCE=my-resource` could be used in its place. The third supplies the credential, which must be a token that Microsoft Entra ID issued for this resource. Every request from Claude Code carries it in the `Authorization: Bearer` header.

One developer still has `ANTHROPIC_FOUNDRY_API_KEY` exported from an earlier test, and another has an `az login` session. Both end up using the token, since `ANTHROPIC_FOUNDRY_AUTH_TOKEN` takes precedence over the API key and over the Azure SDK default credential chain.

Because the configuration goes to multiple users, the team pins model versions before rolling out. Its deployments are named after their model IDs, so it adds:

```bash
export ANTHROPIC_DEFAULT_OPUS_MODEL='claude-opus-4-8'
export ANTHROPIC_DEFAULT_SONNET_MODEL='claude-sonnet-5'
export ANTHROPIC_DEFAULT_HAIKU_MODEL='claude-haiku-4-5'
```